**Compare config across levels** in the Claude for Government admin portal shows whether a saved **Allowed network hosts** list, the hostnames that tools may reach, applies to a particular member. Look up the member and select **Final only**. When your agency has saved no list for that member, **Set by** reads **Anthropic default**. The answer matters on Claude Desktop 6.6395.0 or later, where any saved list, even an empty one, limits the Code tab's preview.